**Choosing a key to read connector requests**

To read which directory connectors members of a Claude Enterprise organization have requested in claude.ai, the API key needs one of three scopes. With an Admin API key, either `read:connectors` or `read:org_audit` works. With a Compliance Access Key, the scope is `read:compliance_org_data`, which is not accepted when the Compliance API is not enabled. These are the accepted credentials for List Connector Requests, a method of the Claude API's beta Connectors API.